**Method and path limits on Claude Tag domain entries**

A domain entry in Claude Tag can allow only some HTTP methods or paths on a domain. Once it does, the environment's network access no longer applies to requests that Agent Proxy, the sandbox's network boundary, receives for that domain. Allowing only `GET` on `example.com` means `POST` is blocked there even if the environment allows everything. Limiting the methods or paths on a `*` entry works differently and leaves the environment's network access in effect.